The Quality Register is one of two live dashboards in Claude for Manufacturing, a reference-implementation plugin in the GitHub repository anthropics/claude-plugins-official. It collects nonconformance reports (NCRs) across skill runs. Each run that writes an NCR or an 8D corrective-action report stores its own row in the `ncrs` collection, then rebuilds the whole page from every row in that collection. The plugin gives a simple reason for keeping it: one run knows one NCR, and a list of open corrective actions needs the others.